**How do I get a config snippet on screen mid-run, character for character?**

*My Claude agent works asynchronously for a long stretch. Partway through, it writes a snippet the user has to paste exactly. Waiting for the end of the turn is too late.*

Give the agent a client-side tool, one that your own application defines and handles, whose only job is carrying a message to the user. The usual name is `send_to_user`. Claude places the snippet in the tool's input, your interface displays that input, and the turn keeps going. The approach is reliable because tool inputs are never summarized: what Claude passes in is what arrives. With Claude Fable 5, also tell the model in the system prompt when to call the tool, since it rarely does so from the definition alone.